Editing an artifact that's on your Claude profile (in beta on Ultra plans) doesn't change what visitors see right away. For most artifacts, people keep getting the previous version until a new one clears the safety and policy check. A deck, design, or other template-based artifact is the exception, because changing it takes it off the profile, and it remains absent until you update it and the check passes. In both cases, the way to submit the edited version is to open Share and click "Update to latest version."